Remote control and remote support sound alike but use different controllers in the Zoom Windows Meeting SDK. Remote control is reached with `GetMeetingRemoteController()`, and remote support with `GetMeetingRemoteSupportController()`. Interpretation is divided in the same manner: sign language goes through `GetMeetingSignInterpretationController()`, while language interpretation goes through `GetMeetingInterpretationController()`. The Zoom plugin's architecture guide in Anthropic's knowledge-work-plugins repository lists each of these getters on its own line.